A provenance tag on the ground truth of a Claude eval states how the expected answers were made. It takes one of three forms: human-written, human-verified, or a model's outputs, and the third form must also name which model. An auditor asks where the ground truth came from and records the reply as this tag. It matters because reference-match scoring, which grades by closeness to the expected answer, favors imitation of whichever model generated the references.